One engineer at a stationery retailer has already called Claude directly through the Messages API; her colleague has been experimenting with an agent framework. Each worries that sample code for a store assistant will suit only the other's approach.

Claude for commerce, an open-source reference blueprint, avoids that split. Its customer-facing shopping agent and its operator-facing merchant agent each come in three working implementations: one on the Messages API, one on the Claude Agent SDK, and one on Claude Managed Agents. Both engineers can read the same agent on the runtime they know and compare it with the alternatives.

After choosing, they can use the Claude Code plugin that ships with the blueprint, which scaffolds the same design against the retailer's own systems. Everything is in the GitHub repository `anthropics/commerce-agents`, as code to fork and adapt rather than a supported product.